Developing an idea with Claude and then producing the images, videos, and voiceovers for it in that same conversation is possible by connecting Higgsfield MCP to Claude. Higgsfield AI, the creative production platform behind Higgsfield MCP, describes this option in its Claude Marketplace listing as a way to create directly from Claude.